**Pull request: add a per-project listing to the session exporter**

*Summary.* Our exporter lists Compliance API remote sessions for a Claude Enterprise organization with no filters. This change adds a cURL call that uses `project_ids[]`, the filter for projects in the new projects experience. (Coverage of some products is in beta.)

```bash
curl --fail-with-body -sS -G \
  "https://api.anthropic.com/v1/compliance/apps/sessions/remote" \
  -H "x-api-key: $ANTHROPIC_COMPLIANCE_ACCESS_KEY" \
  -H "anthropic-version: 2026-10-21" \
  --data-urlencode "organization_ids[]=91012d09-e48b-438e-a489-1bebfd8fa6f9" \
  --data-urlencode "project_ids[]=chan_01Hq7ZkXw3Tn5vB8mRc2LdPy"
```

*Motivation.* The unfiltered list skips project sessions that began before the Compliance API covered these projects for the organization, and the filter lists them. It also skips runs of a project's Claude Code scheduled tasks that have their own session. The filter can return such standalone runs if they started on or after November 24, 2026.

*Notes for the reviewer.*

- Our Compliance Access Key reads several organizations, and a filtered request has to cover exactly one. The call therefore passes the project's `organization_uuid` as its only `organization_ids[]` value. Covering more than one returns a 400.
- Project IDs come from List projects, restricted to entries where `is_coordinated` is `true`.
- Each request takes 1–10 IDs. Projects totaling more than 5,000 sessions cause a 400, as does adding `user_ids[]`.
- Results are not post-filtered on `product_surface`. Alongside the conversation and threads (including task runs inside them), the response contains most sessions moved in from a classic project. Those and the standalone runs keep their own value, such as `cowork_remote`, or `null` for a Claude Code scheduled task run.

*Known limitation.* Sessions that started before November 13, 2026 can be absent whether or not the filter is used.